**Direct tool calls on paginated data**

Direct tool calling on the Claude API means the model itself asks for each tool call and reads each result. With a paginated tool, it has to request every page in turn and then add up every row on its own. In the November 2026 latency cookbook's payout demo, that work cost Claude Opus 5.5 (medium effort) about 4,400 more output tokens than the alternative, programmatic tool calling. There, a script written by the model runs in a code execution container, fetches the pages in code, and the model reads only the total that the script prints.